**Reading a region request from Claude**

A larger y value means lower in the picture, a larger x value means farther right, and (0, 0) marks the top-left corner. Under that convention, a region running from (0, 0) to (200, 100) covers a strip 200 pixels wide and 100 pixels tall at the upper left. This is how Claude asks for a closer look through the Claude Cookbook zoom tool: two points, (x1, y1) and (x2, y2), given in pixels.